The `ant` CLI owns the control plane in the recommended division of work for Claude Managed Agents. Control plane here means creating and updating agents and environments, which are defined as version-controlled files and synced with `ant apply`. The data plane is left to application code: a TypeScript service runs sessions through `client.beta.sessions.create`, passing the agent ID that was stored when the agent was created. Programmatic creation in code is for cases that require it.